**Does an older Argo CD need a private chart copy?**

A regional airline's catering unit runs an Argo CD release from before 3.1 and is about to move its Claude Enterprise MCP tunnel to a new release. A teammate at another site simply pasted a digest into one field, and the developer asks whether she can do likewise.

The method depends on the Argo CD version:

- **3.1 or later:** the chart's digest goes in `targetRevision`. This is what her teammate did.
- **Earlier versions:** the verified chart is copied to a registry that the team controls and that has immutable tags, and the Application is set to the chart's exact version.

Her version calls for the copy. Timing is the same on both paths: the chart is set only after the upgrade procedure's checks pass. She then starts a manual sync and watches the rollout with `kubectl`.